**Q: Porting our Claude Managed Agents setup from Python to C#. I can't find `workflows` or `multiagent` anywhere. Did the names change?**

Only the capitalization differs. C# spells the setting `Workflows` and the block that holds it `Multiagent`, and Go uses those same two spellings. In Python they are `workflows` and `multiagent`. The setting does the same job in each SDK: it sits inside the agent's multiagent block and turns dynamic workflows on or off. Dynamic workflows is the beta feature that lets an agent write workflows, which are programs that run many agents and combine their results, and start workflow runs, which are executions of those programs. So in C#, look for `Workflows` under the agent's `Multiagent` block.